**Q: Smoke test wanted: my key is in an environment variable and I just need to see one Claude reply printed through Apple's framework. What does that look like in Swift?**

With Claude for Foundation Models (beta, for the OS 27 releases and Xcode 27), it takes four steps: build the model, open a session, await a response and print its text.

```swift
import FoundationModels
import ClaudeForFoundationModels

let model = ClaudeLanguageModel(
  name: .sonnet5,
  auth: .apiKey(ProcessInfo.processInfo.environment["ANTHROPIC_API_KEY"] ?? "")
)

let session = LanguageModelSession(model: model)
let response = try await session.respond(to: "Plan a 4-day trip to Buenos Aires.")
print(response.content)
```

The key is read from `ANTHROPIC_API_KEY`, with an empty string as the fallback. The reply is found in `response.content`. API key auth suits development; a shipped app needs App Attest or your own proxy.